`mcp.NewBetaTool` takes one MCP tool and the session it came from, and returns an `anthropic.BetaTool` plus an error that should be checked. It belongs to the `mcp` package of the Claude API's Go SDK and supplies tools to the beta tool runner.

```go
for mcpTool, err := range session.Tools(ctx, nil) {
    if err != nil { log.Fatal(err) }
    tool, err := mcp.NewBetaTool(mcpTool, session)
    if err != nil { log.Fatal(err) }
    tools = append(tools, tool)
}
```

The SDK deals with MCP schemas and results, so neither should be converted by hand.